# Field-by-Field Reference: What Arrives in a Claude Memory Tool Call

The memory tool (`{"type": "memory_20250818", "name": "memory"}`) is stable on the Claude API and needs no beta header. It is client-side: Claude emits a `tool_use` block, and your handler reads the `command` field from the block's `input` and runs the operation. Four of the commands that write data carry different fields.

| Command | Fields | Recommended success reply |
|---|---|---|
| `create` | `path`, `file_text` | `File created successfully at: {path}` |
| `str_replace` | `path`, `old_str`, optional `new_str` | `The memory file has been edited.` plus a line-numbered snippet |
| `insert` | `path`, `insert_line`, `insert_text` | `The file {path} has been edited.` |
| `rename` | `old_path`, `new_path` | `Successfully renamed {old_path} to {new_path}` |

**`file_text`** is the content of the new file. Claude's tool description says `create` "creates or overwrites", so an existing path can turn up. Either overwrite it or return the reference error `Error: File {path} already exists`.

**`new_str`** may be absent, in which case `old_str` is removed and nothing replaces it. With both fields present, one string is swapped for the other:

```json
{"command": "str_replace", "path": "/memories/preferences.txt", "old_str": "Favorite color: blue", "new_str": "Favorite color: green"}
```

**`insert_line`** names the line that the new text follows. It runs from `0`, the top of the file, to the file's line count.

```json
{"command": "insert", "path": "/memories/todo.txt", "insert_line": 2, "insert_text": "- Review memory tool documentation\n"}
```

**`old_path` and `new_path`** take the place of `path`, and they can point to files or directories. Refuse the call if `old_path` is `/memories` itself, and never overwrite an existing `new_path`.

```json
{"command": "rename", "old_path": "/memories/draft.txt", "new_path": "/memories/final.txt"}
```